**Isn't Require SSO a single company-wide toggle in Claude? I only want it for one of our domains.**

It applies per domain, so you can enforce it for one domain and leave the others alone. Under centralized management, in beta on Enterprise plans, the parent organization console at admin.claude.com has two settings: **Require SSO for Claude** and **Require SSO for Console**. Turning them on forces single sign-on for the users of that domain.

You can reach the settings from two places. One is the Domains section inside an identity provider's configuration, which shows the verified domains that sign in through that provider. The other is the Domains page. Parent owners and admins control these settings; admins of child organizations, the individual organizations under the parent, can't see or change SSO enforcement.